Testing the limit is a guardrail for a non-promptable Claude offering, meaning one whose product enforces restrictions on what end customers send, see, or both. The test is an attempt to break the limit. It runs before launch and is repeated when the model, the prompt or a feature changes. The developer keeps a record of the results.